**Q: Checklist for getting an MCP Standards Track SEP from Accepted to Final?**

For a Model Context Protocol proposal that adds or changes observable protocol behavior, SEP-2484 (created 2026-03-27) sets three conformance conditions, and all of them must be met:

1. The conformance repository has merged a conformance scenario that carries your SEP's number as a tag and targets the draft spec-version tag for the upcoming release.
2. A traceability file comes with that scenario, linking the SEP's normative requirements to checks or to documented exclusions.
3. Running the scenario against the SEP's reference implementation produces a pass.

A merged scenario alone is not sufficient if it fails against the reference implementation or arrives without its traceability file. Process SEPs, Informational SEPs and Standards Track SEPs without observable behavior are exempt.